# Code review: a `toolPolicy` for Claude Desktop on 3P

In Claude Desktop on 3P, each entry in `managedMcpServers` can include a `toolPolicy` that assigns a permission to the server's tools by name. This fragment was submitted for an organization whose users run tasks in the **Skip all approvals** mode (bypass permissions mode, version 20.3155.0 or later).

```json
"toolPolicy": {
  "outlook_email_search": "ask-session",
  "sharepoint_serch": "blocked",
  "read_resource": "ask"
}
```

**Line 1: invalid value.** The app accepts `"allow"`, `"ask"`, and `"blocked"`. Anything else, `"ask-session"` included, is read as `"blocked"` for that tool, and the app reports a configuration error. As written, `outlook_email_search` would be unusable. Change the value to `"ask"`.

**Line 2: misspelled name.** The tool is `sharepoint_search`, so this entry matches nothing. Claude Desktop 18.19841.0 or later helps catch this: while the server is connected, the diagnostic report lists every `toolPolicy` name that matches none of the server's tools. An entry whose `transport` is `policy-only` isn't checked by the report, so proofread those names by hand.

**Line 3: correct.** A tool set to `"ask"` still prompts the user in Skip all approvals mode.

The corrected version:

```json
"toolPolicy": {
  "outlook_email_search": "ask",
  "sharepoint_search": "blocked",
  "read_resource": "ask"
}
```

These fixes matter for tasks that skip approvals because the policy is among the controls that still apply there. A `"blocked"` tool remains blocked. Besides the administrator's `"ask"` tools, Claude asks before using a tool that the user set to **Always ask** and before using a built-in connector's write tool that has no policy entry.